To run Westlaw Deep Research from Claude, the CoCounsel Legal external plugin supplies a skill whose allowed tools are limited to `mcp` and `Bash`:

```yaml
allowed-tools:
  - mcp
  - Bash
```

The skill file sits in the anthropics/claude-for-legal repository on GitHub, under the path `external_plugins/cocounsel-legal/skills/deep-research/SKILL.md`. That file declares version 0.1.0 and gives the skill the name `cocounsel-legal:deep-research`.